A vending-machine route planner runs its own tool loop in Go. It saves only the text of Claude's replies, and it decides whether to continue by scanning that text for the word "done".

The Anthropic Go SDK replaces both habits. `resp.ToParam()` converts the `Message` response into a `MessageParam` for history, and it should be appended before tool calls are processed. Comparing `StopReason` with `anthropic.StopReasonToolUse` tells the loop whether to run tools or end:

```go
messages = append(messages, resp.ToParam())

if resp.StopReason == anthropic.StopReasonPauseTurn {
    continue // re-send; cap the number of resumes
}
if resp.StopReason != anthropic.StopReasonToolUse {
    break
}
```

Tools run only on `tool_use`, because any other stop can cut a tool call off. The `pause_turn` check comes first: it means a server-side tool hit its iteration limit. The beta `BetaToolRunner` is recommended over a manual loop.